Claude Sonnet 4.5 and Claude Opus 4.1 were the first two models to get schema-conforming API responses on the Claude Developer Platform, in a public beta that Anthropic announced on November 14, 2025. Claude Haiku 4.5 was not included on that date; Anthropic listed it as coming soon. The feature that began this way is called structured outputs.